Underlord, the Claude-powered agent in Descript's video editor, was associated with higher conversion and wide use in numbers that Descript reported. Free-to-paid conversion was 46% higher among users who engaged with Underlord than among otherwise active free users who did not. Descript also reported that over 30% of all its projects used Underlord at some point in the project lifecycle.